**Agent versions are immutable in Claude Managed Agents, so changing behavior means making a new agent, right?**

No. The versions are immutable, but the agent can be updated. Call the update endpoint with the existing ID:

```
POST /v1/agents/{id}
```

An update that changes the agent bumps its version. Running sessions keep their pinned version, and new sessions get the latest unless they pin one with `{type: "agent", id, version}`. This is preferred over creating a second agent, because rollback and A/B testing between versions rely on reusing one agent object.

There's one exception. If the agent is managed with `ant apply`, edit its file and re-run the command, since an update made outside the files makes the next `ant apply` refuse to run. Managed Agents is in beta.